A research software engineer has been asked to review the planning guidance that Claude follows for her institute's scientists. The main instruction file gives each workflow step in one line, and she wants the full text behind those steps.

The scientific-problem-selection skill, in the bio-research plugin of Anthropic's anthropics/knowledge-work-plugins repository, keeps its detailed guidance in a `references/` folder. Its files include:

```
references/01-intuition-pumps.md
references/02-risk-assessment.md
references/03-optimization-function.md
references/04-parameter-strategy.md
references/05-decision-tree.md
references/06-adversity-planning.md
references/07-problem-inversion.md
```

The skill's `SKILL.md` points to files 01 through 04 for pitching a new idea, and to files 05, 06, 07 and 04 for troubleshooting a problem. For strategic questions it points to the complete folder. One name differs from its module: Skill 6 is called Adversity Response, while its file is `06-adversity-planning.md`.